`notifications/resources/updated` is the message a Model Context Protocol (MCP) server delivers on a subscription stream for a resource whose URI the client listed in `resourceSubscriptions`. In specification version 2026-07-28 it looks like this:

```json
{
  "jsonrpc": "2.0",
  "method": "notifications/resources/updated",
  "params": {
    "_meta": {
      "io.modelcontextprotocol/subscriptionId": 1
    },
    "uri": "file:///project/config.json"
  }
}
```

The `uri` parameter names the updated resource. The `io.modelcontextprotocol/subscriptionId` value in `_meta` is `1` because the `subscriptions/listen` request that opened the stream used `"id": 1`.